Ten minutes after his connector's status changed to **Live**, the developer of a ski-gear rental service adds it from the listing and sees no account prompt. He also wants to know how fast he could pull the prompt if it misbehaves.

The delay is expected in both directions. With sign-up from your connector, part of the Signing in with Claude beta, the **Continue with Claude** dialog box reaches users within about 2 hours once the **Sign-up with Claude** column in the Claude Console reads **Live**. He waits and tries again, and as soon as the dialog box appears he tests from the listing.

Switching it off goes through Anthropic support, and that also takes about 2 hours. If the test from the listing fails, he asks support to turn off the dialog box while he fixes the cause.